Before plugging in the company's real inventory system, a solutions architect wants to trace where a request like "update this price" actually travels and which code runs on his own servers.

In the `merchant_agent_sdk` package of Anthropic's anthropics/commerce-agents repository, the Claude Agent SDK starts the Claude Code CLI, and the CLI makes tool calls named `mcp__merchant__*`. Those calls reach `merchant_tools.py`, an MCP server that runs inside the deployer's own process on top of `MerchantToolExecutor`. The file `agent.py` has two jobs: `make_options()` builds the options, and `run_turn()` sends a turn and collects the result. The store data sits behind a `MerchantBackend`. By default that is the mock `MockRetailMerchant`; in production the architect supplies his own backend, and any `MerchantBackend` can be passed to `make_options`.